`--plugin-dir` and `--plugin-url` are Claude Code command-line flags that both handle plugins packaged as `.zip` archives. Version 2.1.128 extended `--plugin-dir` so that it accepts `.zip` plugin archives in addition to directories. Version 2.1.129 then added `--plugin-url`, which fetches a plugin `.zip` archive from a URL for the current session.

```
--plugin-url <url>
```